Choosing a Claude model for an application that needs tool input delivered during generation, with no server-side buffering? The options are `claude-opus-4-5-20251101`, `claude-sonnet-4-6`, `claude-opus-4-6`, `claude-opus-4-7`, `claude-opus-4-8`, `claude-haiku-4-5-20251001`, `claude-haiku-5-5`, `claude-sonnet-5`, `claude-sonnet-5-5`, `claude-sonnet-5-6`, `claude-opus-5`, `claude-opus-5-5`, `claude-opus-5-6`, `claude-mythos-preview`, `claude-mythos-5`, `claude-fable-5`, `claude-mythos-5-1`, `claude-fable-5-1`, `claude-mythos-5-2` and `claude-fable-5-2`. All of these support the Claude API's fine-grained tool streaming.